**`No file was sent: an organization policy doesn't allow sending files to claude.ai connectors`**

This Claude Code message means that a file intended for a claude.ai connector was not sent, because a policy set by your organization forbids it. The same block has a second wording, `Your organization's settings don't allow sending files to connectors`. In both wordings the cause is the organization's policy on sending files from Claude Code to connectors.